In a Ruby workout planner, Claude builds a twelve-week schedule by passing it as the arguments of a save-plan tool. Those arguments are long, and the screen sits still while they are written. The developer wants a preview pane that shows the schedule data filling in.

With streaming in the Anthropic Ruby SDK, tool input arrives as fragments. On a new stream created with `tools:`, each fragment comes in an `Anthropic::Streaming::InputJsonEvent`, whose `partial_json` holds the piece:

```ruby
stream = client.messages.stream(
  model: :"claude-opus-5-6",
  max_tokens: 64000,
  tools: tools,  # includes the save-plan tool
  messages: [{ role: "user", content: "Plan twelve weeks of 10K training" }]
)

stream.each do |event|
  print(event.partial_json) if event.is_a?(Anthropic::Streaming::InputJsonEvent)
end
```

The `is_a?` check is there because `stream.each` yields raw events and helper events alike. These pieces suit a preview. The complete, parsed input is found afterwards in `stream.accumulated_message`.